Which comes first, the signed record or the event a customer can read? A developer drawing a sequence diagram for a car-wash loyalty app has the two arrows in the wrong order.

For Claude Platform's Access Transparency, available to eligible customers, the transparency log (in beta) is written first. When an event becomes eligible to appear on the organization's Activity Feed, Anthropic appends it to the log as a leaf. The feed serves the event only after that. An entry can therefore sit in the log briefly before its event reaches the feed, and that gap is not a discrepancy. The log never reveals an event early, because nothing enters it before it is eligible to be served.

The diagram's box for the leaf also needs a label. A leaf is a deterministic serialization of the event's documented fields.